**`CLAUDE_CODE_SUBPROCESS_ENV_SCRUB=1` and project sandbox settings**

`CLAUDE_CODE_SUBPROCESS_ENV_SCRUB=1` was changed in Claude Code 2.1.359 (January 5, 2027) to ignore sandbox settings such as `allowUnixSockets` and `httpProxyPort` when they sit in project or local settings. For them to count, move them to one of three places: user settings, the `--settings` flag, or managed settings.